`BetaToolRunner` is the Claude API Java SDK's beta tool runner, which runs tools when Claude calls them and manages the request/response cycle. It is returned by `client.beta().messages().toolRunner(...)`, which takes the beta `com.anthropic.models.beta.messages.MessageCreateParams`. Tools are registered with `addTool`, and the runner is iterated with a for-each loop that yields `BetaMessage` objects. In the code, `getWeather` and `calculateSum` are `BetaRunnableTool` instances.

```java
BetaToolRunner runner = client.beta()
    .messages()
    .toolRunner(MessageCreateParams.builder()
        .model(Model.CLAUDE_OPUS_5_6)
        .maxTokens(1024)
        .addUserMessage("What's the weather like in Paris? Also, what's 15 + 27?")
        .addTool(getWeather)
        .addTool(calculateSum)
        .build());

for (BetaMessage message : runner) {
    IO.println(message);
}
```